PR Steward is a beta agent in Anthropic's Claude Ship, introduced on November 23, 2026, that works to keep a pull request green. It steps in on failing CI (continuous integration) checks, on merge conflicts, and on review feedback. That feedback can come from Claude Ship's Code Review, from other review tools, or from team members. PR Steward is designed not to approve or merge pull requests.